**Starting with hard cases before any moderation code**

Some posts are difficult for a moderation system to handle well, and these belong in the preparation from the start. Before developing a solution with Claude, a team writes samples on both sides of the line, some deserving a flag and some not, and makes sure edge cases and challenging scenarios are among them. Only afterward does the team review the samples and define its moderation categories.